**Q: How much does "Haiku subagents plus a Sonnet decider" actually save? Numbers, please.**

In the saved run of the Claude Cookbook's "Cost Optimization on the Claude API" (August 9, 2026), five Haiku subagents gathered facts and one Sonnet call decided each auto claim. The two trials cost $0.0188 and $0.0187 per task, or $188 and $187 per 10,000 tasks. That was roughly 90% under the Opus baseline, which cost $0.2906 per task at high effort without caching. Each trial used 120 requests for the ten-claim eval.

Accuracy fell short, at 9/10 in both trials. The setup cleared every escalation case but wrongly denied the same routine claim, CLM-003, each time. Agent loops are nondeterministic, so local results may differ.